A law review editor is cite-checking an article whose author quotes several judicial opinions at length. One sentence reads oddly, and he suspects that a word was dropped or changed somewhere between the opinion and the draft. He wants to compare the quoted words with the case.

Descrybe Legal Engine, a Claude marketplace plugin for U.S. primary law, has this capability. Its Descrybe Connector gives Claude access to legal research tools and can verify quoted language against known cases. The last of the 13 tools on its listing is named `verify_quote`.

The editor can give Claude the quoted sentence and the case that the author attributes it to, then ask for verification. The listing describes this check as running against known cases. The connector can also retrieve the case PDF if he wants to read the opinion himself.